Can a platform extend Enterprise Frontier Safeguards (EFS) two levels down, to the customers of its customer? Onboarding alone can't do that, and the question goes to the platform's Anthropic account team. What onboarding can provide, for a customer who serves Claude onward, is narrower. Provided the customer is eligible, wants EFS, and identifies the relevant requests to the platform, EFS is given to that customer's internal use only.